Kwame moderates a writing platform where a Python service sends prompts to Claude Code. His retry logic resends anything whose `terminal_reason` reads `"api_error"`, and he noticed that it also resends prompts Claude simply declined to answer.

The Python Agent SDK marks a declined response in a different place. On a `ResultError` (Python Agent SDK 0.2.140 or later, raised when a run ends with an error result message), a declined response has `stop_reason` `"refusal"`, read from `data["stop_reason"]`, and usually `subtype` `"success"`. Its `terminal_reason` does not single it out: it can read `"completed"` or `"api_error"`. Kwame therefore tests for the refusal before anything else:

```python
def should_retry(e: ResultError) -> bool:
    if e.data.get("stop_reason") == "refusal":
        return False
    return e.terminal_reason == "api_error"
```